News qualifies for the earnings preview only if it is material, dates from the past 60 days and could affect the coming print or guidance; three to five such items are listed, each a single line of date, headline and short impact assessment. Looking ahead, another three to five bullets of one or two sentences cover possible surprises, the concerns of bearish investors and what management has to deliver. On page 2 of its report, S&P Global's earnings-preview-single skill heads these lists "Recent News & Developments" and "Themes to Watch" respectively.